**Which package is the main one in Anthropic's C# SDK?**

*Seven packages in the repo. Which is the base SDK?*

The package named simply `Anthropic`, with no suffix, is the core Anthropic SDK for C#. It lives in the anthropics/anthropic-sdk-csharp workspace next to six packages whose names add a suffix after a dot. Five of those are provider packages: `Anthropic.Bedrock`, `Anthropic.Foundry`, `Anthropic.Vertex`, `Anthropic.Aws` and `Anthropic.GoogleCloud`. The sixth, `Anthropic.Mcp`, contains MCP helpers.

For the version history of the core C# SDK, read the changelog of the `Anthropic` package. The other six packages track their releases in changelogs of their own.